# Migration review: a client written for self-hosted Claude Managed Agents 0.16.0

A team is moving its self-hosted Claude Managed Agents server from 0.16.0 to 0.20.0. The reviewer examined how the team's client talks to the server and raised five findings.

**The client submits tasks with `user.define_outcome`.** Releases after 0.16.0 have no outcomes and answer this event with a `400` error. Send the task as a `user.message`. Any outcomes already open should complete before the upgrade, or they end up with no verdict.

**It sends a number for a memory store's `access` field.** After 0.16.0 the numbers trade meanings, so the store gets the opposite permission and no error reports it. Use the names `read_only` and `read_write`.

**It treats a closed event stream as a finished turn.** After 0.16.0, a stream that carries no event for 10 minutes is closed without an error, although the turn might still be running. The client should reconnect and list past events. Operators can raise `limits.event_stream_idle_timeout` until that fix ships.

**It reuses one single sign-on token.** Releases after 0.17.0 close an event stream 1 minute after that token expires. The turn keeps going, and again the client sees no error. On reconnecting, present a fresh token, then list past events to recover what was missed.

**It handles a custom tool named `ant__lookup`.** After 0.17.0, the `ant__` prefix is disallowed for custom tool names, and an agent that has such a tool can't start sessions. Publish a new agent version with the tool renamed, for example to `lookup`, and point coordinators and clients to it. The client must accept both `ant__lookup` and `lookup` until existing sessions end.